The inventory-planner skill in Anthropic's Small Business plugin, published in the GitHub repository anthropics/knowledge-work-plugins, includes a reference file named `po_drafting.md`. That file covers turning an approved buy list, meaning the items the owner has agreed to restock, into purchase orders and vendor emails. It places a gate in front of both documents: Claude produces neither one without an explicit yes from the business owner. The stated reasons are that a purchase order commits the owner's money and a vendor email goes out under the owner's name.